**Intake form: adding your MCP server to our self-hosted Claude Managed Agents deployment**

Answer each item so that the operators can edit the server's settings file.

**1. Exact hostname.** It goes in `mcp.allowed_hostnames`, the list of MCP servers that the Managed Agents server can connect to. The match is exact, the list has no default, and an unset list means no MCP connections. Don't request an entry in `egress.allowed_hostnames` for this purpose. That is a separate list of exact public hostnames, also without a default, for sandbox traffic through the egress gateway.

**2. Ports.** Choose all ports or named ports. For all ports we list the host alone. For named ports we write one `host:port` entry each. We can't do both for the same host, because the server then doesn't start.

**3. Private address?** If the hostname can resolve to one, we also add it to `mcp.private_hostnames`, a file-only setting.

**4. Largest tool result.** A session keeps at most `mcp.max_result_bytes` bytes of one result, and the server drops the remainder. The default is `8388608` (8 MiB), and the smallest allowed setting is `1024`. The server refuses a response over 8 MiB, however high the setting is.

**5. Agent tokens wanted?** These are the signed tokens of the agent identity feature. To receive them, send an `audience` URL and `urls`, the URL prefixes of your MCP servers. Together they form one entry in `agent_identity.direct.audiences`, which has no environment variable.

**6. Use of the actor claims.** While `agent_identity.actor.enabled` keeps its default of `true`, a tool call's token carries `actor_sub`, the subject of the caller that created the session, and `actor_iss`, the `issuer_url` of the `auth.issuers` entry that the caller signed in through. Confirm that your server doesn't treat either claim as the caller's approval of the call.